`/skills` in Claude Code lists the skills available from three kinds of sources: project, user and plugin. It doesn't list bundled skills. Those appear elsewhere, in the skills section of the output from `/context`, the command that breaks down what occupies the session's context window. A bundled skill being absent from `/skills` is therefore expected behavior.